**We get steady traffic all day. A teammate says we should pre-warm the Claude cache anyway as best practice. Right?**

Not for that traffic pattern. Pre-warming means sending a `max_tokens: 0` request to the Claude API so the prompt cache is written before real requests arrive. With continuous traffic, where requests come no more than the cache's TTL (time to live) apart, the real requests already do that job.

The first real request writes the entry, and every one after it hits the cache. A separate warm call on top of that is a pure extra write. With the default cache, requests arriving more often than every 5 minutes keep the entry warm without help, so you can skip the pre-warm.